Starting a new conversation or task on certain models in Claude Desktop on Claude for Government lets Claude keep about one million tokens in view at once, where each token is roughly a word or a piece of one. This capacity is called the 1M context window. Only some models offer it. If your Claude Desktop is older than 2.31226.0, such a model is listed twice, so confirm the 1M entry is chosen before you begin.